# Troubleshooting: MCP tunnel client and the network path to Anthropic

**Applies to:** Claude Enterprise MCP tunnels on Helm or Docker Compose, including research preview tunnels on release 3.0.0 or later. The tunnel client is the component that connects to Anthropic's tunnel endpoints, which its log calls `relay`. Some networks send that traffic through a forward proxy.

**Symptom: `certificate signed by unknown authority`.** The fix lies in the forward proxy setup. Begin at the step **Choose what the forward proxy inspects**, and at **Continue the deployment** pick the case for a running stack. The case for a failed setup is meant for the same message in the setup log.

**Symptom: `HTTP 403 Forbidden`.** Issuing another token changes nothing. Review the restrictions that your organization uses:

- If an egress address is missing from the IP allowlist, ask an Owner to add it.
- On a forward proxy, permit WebSocket upgrades.
- Where a Tenant Restrictions list exists, put the tunnel's organization on it.

**Symptom: `relay disconnected, reconnecting`.** The line alone doesn't point to a network fault. Anthropic can close a connection at any moment, for example while deploying. The client reconnects without help, and new requests travel over another open connection. Investigate when the `attempt` value climbs steadily, when every connection is down for more than 1 minute, or when a pod is no longer Ready. In those cases, treat it as a tunnel client that never connects: run the client's `doctor` command and fix the check that fails. On Helm, substitute a pod that isn't Ready for `<pod>`:

```bash
kubectl -n mcp-tunnel exec <pod> -c tunnel-client -- \
  /tunnel-client doctor --config /etc/tunnel-client/config/tunnel-client-config.yaml
```